To find the escalation chain of manager, GC and risk committee in a profile for Anthropic's Product Counsel plugin, a user looks under People, which also names the marketing counterpart and product partners by surface. The launch review template, launch-radar watcher cadence and matter workspaces sit under Workflow. Status for Jira, Linear, Asana, Slack and document storage, plus fallbacks, sits under Integrations. This grouping comes from the profile map in `/product-legal:customize`, a skill in the anthropics/claude-for-legal GitHub repository.